**Q: I was told to switch on Web Search so Claude can look up recipes, but I see no toggle anywhere. Is my app broken?**

Probably not. Whether the toggle exists depends on which version of the Claude interface you have. The new Claude experience has no web search toggle at all, and Claude searches the web by itself when doing so helps with your request.

If your chat bar does offer Web Search, make sure it is turned on. That lets Claude look online for things like recipes and reviews, for instance after it has read a Messages thread about a potluck through Claude for Desktop on a Mac and needs dessert options that match the details.